**Q: I keep seeing "Quartr" mentioned alongside Claude. What is it, and where do I find it?**

Quartr appears as a plugin in the Claude marketplace on claude.com, at https://claude.com/marketplace/plugins/quartr. Its one-line description there reads "Financial data and AI infrastructure for company research." The page carries an "Add to Claude" option, which opens in a new tab. Below the description, Quartr explains that it covers material said and published by public companies, and the page names the plugin's tools, among them `search_companies`, `list_events`, `read_document` and `get_financials`. In short, it is a plugin aimed at people who research companies and want public company data available in Claude.